Which KMS provider backs a Claude API external key config, and the coordinates used to authenticate to it, are described in one object with a separate shape for AWS, Google Cloud and Azure. Those shapes are `BetaAWSExternalKeyConfig`, `BetaGCPExternalKeyConfig` and `BetaAzureExternalKeyConfigParam`, and null is accepted too. The object goes in the `provider_config` body parameter of the beta Update External Key endpoint. It is locked after any workspace references the config, and a Google Cloud key's provider and `key_name` are fixed regardless.